Anthropic's page for the "Scheduled tasks" webinar with Andela, set for Dec 22, 2026, states the problem that the session addresses in one sentence: "Weekly updates get skipped and urgent emails get missed when they depend on someone remembering." It goes on to say that attendees will see how scheduled tasks, meaning recurring work that Claude runs on a schedule, handle that work while the user is away.